**Enterprise Frontier Safeguards workspace creation: lasting effects and one rule**

Enterprise Frontier Safeguards (EFS), in beta, brings lasting effects when a platform on Claude Platform creates a workspace linked to a customer. Access Transparency turns on for that workspace and stays on permanently. The customer's bucket, whether Amazon S3 or Google Cloud Storage, becomes tied to the platform's Anthropic organization from the first attach that succeeds. EFS also carries a rule against protected health information, which the platform should read, along with what EFS changes, before creating the workspace.